**Q: We show git pushes in our UI using `vcs_state_changed` events. What changed in them across recent Claude Agent SDK for TypeScript releases?**

Three releases refined these events:

- **0.3.232** populated the `branch` field for push operations, taking the value from the pushed ref.
- **0.3.234** made the events report the directory the shell finished in, so an inner `cd` within a command is reflected.
- **0.3.238** changed push events to emit one event per pushed branch.

The last change is the one most likely to affect a UI. From 0.3.238, a push of two branches yields two `vcs_state_changed` events, so code that counts events as push commands will overcount. Use `branch` to label each one.